**`client_assertion_type` and its three companion fields**

`client_assertion_type` is set to `urn:ietf:params:oauth:client-assertion-type:jwt-bearer` in the Okta token request used for Workload Identity Federation to the Claude API. It is one of four form fields POSTed to the issuer URL plus `/v1/token`, shown here in Python:

```python
data={
    "grant_type": "client_credentials",
    "scope": "anthropic.access",
    "client_assertion_type": "urn:ietf:params:oauth:client-assertion-type:jwt-bearer",
    "client_assertion": build_signed_client_assertion(),
}
```

`anthropic.access` is an example scope name. `build_signed_client_assertion()` stands for your own code, which builds an RFC 7523 JWT signed with the Okta app's private key.